A waitlist controls entry, and US subscribers come first: those were the access terms Anthropic gave on October 21, 2026 for a research preview of its new proactive-agent app. The account type listed was Individual, and the eligible plans were Pro, Max, and Ultra. These terms apply to the research preview of Claude Duet.